The path `/v1/compliance/apps/chats/files/{claude_file_id}` in Anthropic's Compliance API addresses a file referenced in chat messages. A GET returns the file's metadata without downloading its content. The sibling `/content` endpoint downloads the binary bytes. A DELETE permanently removes the file, a destructive operation that cannot be undone.

```http
GET /v1/compliance/apps/chats/files/{claude_file_id}
GET /v1/compliance/apps/chats/files/{claude_file_id}/content
DELETE /v1/compliance/apps/chats/files/{claude_file_id}
```